A dental lab's order checker emails "All cases verified" whenever its overnight job finishes without an error. One morning the email goes out although several cases were never sorted out, and one planned stage left no trace at all.

The job is a dynamic workflow run in Claude Managed Agents (beta). On `workflow_run.status_ended`, this result means only that the workflow finished:

```json
{"type": "completed"}
```

It is no sign that the work passed. Phase events are no proof either. A phase is a stage the workflow declares, and `workflow_run.phase_started` and `workflow_run.phase_ended` say which one is open, not whether its work got done. A run can complete with listed phases that never started, and nothing is sent for those. The email can honestly say the job finished, while "verified" has to rest on inspecting the work itself.